**When Anthropic stops serving an Agent Proxy version**

Anthropic can stop serving a version of the self-hosted Agent Proxy. A proxy on such a version needs an update, which means moving its Claude Code to a newer version and restarting it. If your secrets file has an `identity:` entry, limit that entry's cloud access beforehand, since a newer proxy can allow cloud calls that the current one refuses. The sign of this situation is an error stating that the proxy's version `is no longer supported`.